**After the user approves, does Claude call my server directly?**

*I set up my callback route like a webhook receiver, expecting a server-to-server request. What arrives, and can I trade the code in immediately?*

The callback travels through the browser. In Sign in with Claude (beta), once the user has signed in and approved your app, `auth.claude.com` redirects their browser to your redirect URI, and the browser delivers that request to your back end. It carries three values: the one-time code, `state` (the random value you stored when the sign-in began), and `iss` (the sign-in's issuer).

```text
https://app.example.com/claude/callback?code=AUTH_CODE&iss=https%3A%2F%2Fidentity.anthropic.com%2Fusers&state=RANDOM_STATE
```

Checks come before the exchange. Step 2 verifies `state` and `iss`, and you stop if either is missing or doesn't match. Only afterward does Step 3 send the code to `auth.claude.com`.